**Budgeting output tokens for `cited_text`**

*Building a cost spreadsheet. Responses with Claude citations carry big `cited_text` strings, so I'm adding them to the output token column. Correct?*

Take them out of that column. In the Claude API's citations feature, `cited_text` is the field holding the quoted passage from your document, and it does not count toward output tokens. This is why moving from a prompt that asks Claude to write out direct quotes to the citations feature might reduce your costs. The saving is possible rather than certain, and it applies when your current approach has Claude output the quotes. Your spreadsheet should also allow for a slight rise in input tokens, which comes from system prompt additions and document chunking once citations are enabled. When you pass `cited_text` back in later turns, it isn't counted as input tokens either.